On a ferry operator's intranet, each plugin page has a details panel and a "get newest files" link. The developer built both URLs with the word `latest`. The panel loads, and the link returns `400`.

The Plugins API treats the two endpoints differently. `GET /v1/organizations/plugins/{plugin_id}/versions/{version}` accepts the literal `latest` and resolves it to the plugin's `latest_version_id` at the time of the request. The download endpoint, `GET /v1/organizations/plugins/{plugin_id}/versions/{version}/content`, needs a real version ID, which starts with `pluginver_`.

Resolve the ID before downloading. Read the plugin's `latest_version_id` for the newest version, or `served_version_id` for the one members are served. Calling `GET /v1/organizations/plugins/{plugin_id}/versions/latest` and using the returned `id` also works.

Both endpoints need an Enterprise Admin API key with `read:plugins`. The Plugins API is available to Claude Enterprise organizations, and not to Claude Console organizations or those with HIPAA readiness enabled.